**Nervous question: if I deliver a pending `user.custom_tool_result` after the cap is reached, will the agent wake up and fire off more model calls?**

It won't. A Claude Managed Agents session (beta) that is at or over its budget accepts `user.tool_result` and `user.custom_tool_result` because they settle work already in progress. The platform records the result without triggering a new model request, and the session stays paused at its budget until an update changes or removes the cap.

Sessions with async tools can look different for a moment. After your tool result or confirmation, such a session can go `running` again, still with no model request, before it goes idle with `budget_reached`. Open work in that kind of session can add to list cost until it ends.